**Shipping one skill through the organization plugins directory**

A single skill meant for Claude Desktop on 3P should be wrapped in a plugin before it is copied to `org-plugins/`, the system-wide organization plugins directory. The skill goes at `skills/<name>/SKILL.md`, for example `skills/security-review/SKILL.md`. The wrapper matters because the app passes over any folder without a manifest, unless `agents` or `mcpServers` is declared in the frontmatter of a top-level `SKILL.md`. The manifest that the wrapping plugin needs is `.claude-plugin/plugin.json`.